**What URL do I call to get my organization's Messages API token usage over time?**

The Get Messages Usage Report endpoint returns your organization's Messages API usage aggregated into time buckets. On the Claude API, send a GET request to:

```
https://api.anthropic.com/v1/organizations/usage_report/messages
```

Before you build on it, know that `GET /v1/organizations/usage_report/messages` belongs to the legacy Usage and Cost API. A new integration should call `GET /v1/organizations/analytics/usage` in the Usage and Cost Analytics API instead. The older address is mainly relevant if you already maintain code that uses it, and Anthropic offers a guide titled "Migrate from the Usage and Cost API" for moving such an integration over.